The Claude Science migration FAQs are for people who used the standalone Claude Science desktop app and want to bring their work over. Claude Science is a beta feature that adds scientific research tools to Claude, and its access is moving from that desktop app into Claude at claude.ai/science. Questions on other topics are handled by the Claude Science documentation.